Every month Kwame, who administers Claude Code for a large company, exports spending figures and reworks them in a spreadsheet. His company negotiated its own rates, so the numbers that developers see are list prices and never match the contract.

The `modelPricing` managed setting, added in Claude Code 2.1.243 (August 25, 2026), fits this need. It holds an organization's contracted per-model rates and its discount multiplier, and Claude Code uses them instead of list price in three places: the `/cost` command, the status line and telemetry cost figures. Because `modelPricing` is a managed setting, Kwame configures it in the organization's managed settings. With his contracted rates and multiplier entered there, a developer who runs `/cost` sees figures based on the company's rates, and the telemetry cost figures use the same rates.